The fast decision tree in the Meeting SDK Unreal 5-Minute Preflight Runbook, a file of the Zoom plugin in Anthropic's knowledge-work-plugins repository, maps symptoms to likely causes. Its first entry covers 401 and signature errors. According to the runbook, these point to the claims in the backend-generated signature, to time skew, or to a mismatch in the Meeting SDK app credentials.